**One starting point instead of two**

A member of a Claude Enterprise organization doesn't have to pick between chat and Cowork before beginning a task, whether working in a browser, in the desktop app, or on mobile. The merged product that removes that up-front choice is called the unified Claude experience, and admins control it through a setting labeled Chat and Cowork unified. It has reached general availability for Enterprise, although organizations with customer-managed encryption keys, the HIPAA-ready configuration, or zero data retention for Claude Code can't use it yet.